**Decision guide: will the TRES balance validation skill check this wallet?**

The TRES Finance plugin for Claude Code includes a skill named `tres-asset-balance-validation`, which validates TRES wallet balances against DeBank and writes the discrepancies up as an interactive HTML file and as a PDF. These questions settle whether it applies to a request and to a given wallet.

**Is the request the right kind?** The skill is meant for a user who wants TRES balances validated, verified, cross-checked or audited against on-chain data or DeBank. It also fits a user who asks whether their balances are correct or who wants to see discrepancies. Example phrases are "Check my wallets against DeBank" and "Validate my balances".

**Is the wallet an exchange account?** A wallet with `isExchange: true` is skipped. Validation needs `isExchange: false`.

**Is it on an EVM platform, with a `0x...` address?** Both are required. The supported EVM platforms are Ethereum, Arbitrum, Optimism, Polygon, Base, Avalanche, Binance, Gnosis Chain, zkSync, Fantom, Celo, Berachain, Linea, Scroll, Sonic and HyperEVM. Non-EVM wallets, including Bitcoin, Tezos and Tron, are not validated. The skill gives a DeBank limitation as the reason that only EVM-compatible wallets are supported.

**Does it hold anything?** An empty wallet, meaning one with no asset balances, is skipped as well.

A wallet is compared with DeBank when it is a non-exchange, non-empty `0x...` wallet on an EVM platform.